A change to the `allowedWorkspaceFolders` list, or to its read-only entries, does not reach Claude Desktop SSH remote sessions that are already running. Those sessions keep the old list, even while Claude Desktop is connected, until Claude Desktop starts a new Claude Code engine for them. An administrator can end the old engine manually.